**Q: Our admin says the company has a spend cap, but my usage-credits row in Claude Code `/usage` shows just my spend with nothing next to it. We're on Enterprise. A colleague has no row at all.**

Both displays are normal on Team and Enterprise plans. The row reports your personal spend for the current month and compares it with a limit your organization set only when that limit applies to you. An organization-wide cap is never displayed there. If you have no limit of your own, you see the spend alone, which matches your screen.

Your colleague most likely has usage credits off: while they're off for a user, `/usage` omits the usage-credits row for that person.